**Q: Once a Claude API conversation has started, effort is locked in until it ends. That's what I was told, anyway. Still true?**

No. The Claude API gives you two ways to change effort while a conversation is under way, and both are described at `https://platform.claude.com/docs/en/build-with-claude/effort.md`. Effort is a parameter with several levels, and the levels trade cost against quality. The same page lists those levels and lays out the cost-quality tradeoffs, which is what you need in order to decide when a change is worthwhile. It also explains how effort interacts with thinking, so read that part too if your requests involve thinking.